A medical device trial has to track complications specific to the device: malfunctions, related infections, and the need for removal or revision, compared with predicate device rates when those are available. Trials with ECG or cardiac assessments count how often QTc exceeds 480 ms or rises by more than 60 ms, and how often left ventricular ejection fraction falls by over 10% or sits below 50%. Out-of-range vital signs, for example systolic pressure above 180 mmHg or heart rate above 120 bpm, are also tallied. These items appear in the safety analyses of the clinical-trial-protocol skill in Anthropic's anthropics/healthcare repository.